Not every agent event in Claude Managed Agents (beta) contains an answer. Two of them report on the process. When the agent is moving ahead through extended thinking, the client sees `agent.thinking`, which omits the thinking content itself. When history had to be compacted to stay within the context window, the client sees `agent.thread_context_compacted`.